"How much free Claude API usage do we get each month?" asks the head of a marine biology lab, who wants a script that labels dive logs by species and site. The lab is on the discounted Scientists version of the Claude Team plan, with four Standard seats and one Premium seat, and she expects the discount to shrink the allowance.

It doesn't. Discounted Team plans (Nonprofit and Scientists) receive the same monthly API credit per seat as regular Team plans: $20 USD for each Standard seat and $100 USD for each Premium seat. Team credits are pooled into one balance, capped at $500 USD. Her lab's seats come to 4 × $20 + $100, or $180 USD a month.

Individual plans have flat amounts instead. Claude Max includes $100 USD a month, and Claude Ultra includes $200 USD.